# Pairing session: what goes in `url`, `path` and `error`

Two engineers were wiring download reports into their executor for Claude's browser use tool (`browser_toolset_20260801` on the Claude API). Such reports are entries in `state_changes`, inside a `browser_state` block, that the API turns into text for Claude.

**Ines:** For `download_started`, I'm sending the link's address.

**Tomas:** It should be the final URL that serves the file, after redirects. That value comes from the remote server and often has signed credentials in the query string. Strip the parameters you don't want in Claude's context, and sanitize it before reporting it or deriving a filesystem path from it.

**Ines:** I also escape quotes and backslashes so the line renders cleanly.

**Tomas:** Remove that step. The API puts `url`, `path` and `error` in double quotes and escapes inner double quotes and backslashes on its own. Your job is the limits: those three and `download_id` can each be at most 4,096 characters, with no control characters and no Unicode line or paragraph separators. `size_bytes` has to be a non-negative integer.

**Ines:** So a multi-line browser error message can't go into `error` as it is.

**Tomas:** Right, newlines are control characters. `error` is optional and belongs to `download_failed`, which you send when a download fails or gets canceled. Supply the reason if the browser provides one.

**Ines:** Last one. Our browser saves files in a container that the bash tool can't reach. Do I still send `path` on `download_completed`?

**Tomas:** No. Include it only if another tool in the same environment, like bash or `file_upload`, can read the file there. In your setup the download is identified by `download_id` alone:

```json
{
  "type": "download_completed",
  "download_id": "dl-3",
  "url": "https://example.com/files/catalog.csv",
  "size_bytes": 1024
}
```